**Briefing: what the /call Me plugin installs and contacts**

This briefing covers the parts of /call Me, the Claude marketplace plugin through which Claude calls or texts a user's phone.

**Where does it run?** The plugin runs a local MCP (Model Context Protocol) server, along with hooks and background monitors. One included component, Callme, runs on the user's own computer.

**What handles the phone contact?** A second item, with the similar name `call-me`, calls or texts the user's actual iPhone or Android phone and deals with replies from the /call-me app. According to its description, it is meant for moments when the user says something such as "text my phone", "ring me", "call me" or "phone me if something comes up".

**Which events trigger it?** Hooks are parts that run when a specific event happens, and the plugin has four. Two mark the edges of a session: `SessionStart` runs as a session starts and `SessionEnd` runs as it ends. The other two fall within the conversation: `UserPromptSubmit` runs when a prompt is submitted, and `Stop` runs when Claude finishes responding.

**Where are its files?** They are kept in `~/.aiphone`.

**What does it connect to?** The plugin's marketplace listing says that callmemcp.com is the only domain it contacts.